**MongoDB's seller profile on AWS Marketplace**

MongoDB's seller profile is where Voyage AI models are available on AWS Marketplace. This availability is in addition to access through the `voyageai` Python package, the official TypeScript client and the Atlas Embedding and Reranking API. Instructions appear in the MongoDB documentation under "Deploy Voyage AI models using AWS Marketplace". Voyage AI by MongoDB is a third-party embeddings provider, relevant to Claude Platform developers because Anthropic has no embedding model of its own.